While configuring a reverse proxy for her team's Model Context Protocol (MCP) server, Dana finds an old GET route that clients held open to hear from the server. The team is moving to the stateless version of the protocol, and she asks whether MCP still uses that route.

It does not. SEP-2575 ("Make MCP Stateless"), a Final proposal created 2025-06-18, removes the HTTP GET endpoint that the Streamable HTTP transport used for server-to-client messages. In that version of the protocol, all communication uses POST. The replacement is the `subscriptions/listen` RPC: a client sends it via POST, and the server responds with an open SSE stream (`Content-Type: text/event-stream`) that carries the notifications the client opted into. Dana's proxy therefore has to handle POST requests whose responses may be long-lived streams.

The proposal is a historical record; the current MCP specification defines the authoritative requirements.